**Q: Our plant is fussy about memo formats, and reviewers notice right away when something looks off. Which format will the Claude for Manufacturing trade study memo come in?**

The trade-study-report skill writes its decision memo in the plant's own memo template, provided one was captured at `onboarding`, the plugin's setup skill. The reason is that a trade study goes into the design record and gets defended in a review, so it has to arrive in the shape that record expects. Without a captured template, the skill falls back to prior trade studies for format, and then to a neutral structure. It names which format was used, so nobody mistakes the fallback for the plant's own.